An organization's own proxy between Claude Desktop on 3P and the inference provider in an Amazon Bedrock deployment should pass each request through unchanged. In version 19.39161.1 or later, Claude tab sessions in **Manual** mode ask the provider to review Claude's shell commands and sub-agents. If the proxy refuses the requests that ask for this review, turns in the Claude tab can fail.